**Counting the cost: one case against three hundred runs**

Consider a team using `/claude-api hillclimb` to tune a Claude-powered app against a fixed eval. The approved plan is 100 cases at 3 reps, so a full pass is 300 case runs. This round edits a tool config.

A tool config is a config-surface lever, as are model parameters and `effort`: the server validates it at create or call time, which is not true of prompt content. Suppose the new value is invalid.

*With a premise probe.* One case runs first, to confirm that the setting is accepted and, where the response exposes it, echoed back. It fails with a loud validation error. The mistake has cost one case.

*Without one, on a forgiving runner.* The runner degrades the config error into retries or scored zeros and carries on through the full set. All 300 runs go by, and the score describes a rejected setting.

After fixing the value, the team applies the next gate. The runner prints the scope it actually resolved, as case count × reps × model × estimated cost, and that line is checked against the plan. Had it shown 120 cases where the plan says 100, the pass would halt there, because a case-count mismatch is a stop and not a warning.

The third gate is a canary, a single case compared with the baseline's errors and latency before an expensive or unattended pass. All three gates rest on the same asymmetry: none spends more than one case, and the pass spends every case.